Only the code or the link comes back, and "never the rest of the email": that is the limit one Claude marketplace listing states for what its plugin hands over from a test inbox. The same listing says the code or link is returned as soon as it arrives, at an address the plugin provides, and that a missing email comes with a reason for its absence. The plugin making these claims is Proxy Mail QA.